Running unattended overnight is safe for one Claude for Manufacturing chain, the plugin's README says, precisely because that chain writes nothing to a system of record. Its dashboard is kept in the user's own artifact store instead. It contains no approval gates, meaning points where it waits for a person's yes, and none of the other four chains shares that property. The chain in question is Morning plant pulse, which passes from `data-consolidate` to `daily-production-report` on a schedule.